**What am I looking at in the course screenshot of the inspector before it connects?**

In the Claude Academy course "Building with the Claude API", the first MCP Inspector picture has a few fields and a status label. What are they?

**Answer:** That picture shows the dashboard of version 1 of the MCP Inspector, the browser-based testing tool in the Python MCP SDK, before the MCP server is connected. It displays the transport type, which is STDIO in the course's example, and the command, which is `uv` in that example. Alongside those are a "Connect" button and the status "Disconnected". Your own screen may not match, because `mcp dev` now starts version 2, where you turn on the switch on your server's card instead of clicking "Connect".